**What's the YAML for allowlisting an MCP host in self-hosted Claude Managed Agents? And does one entry cover everything beneath that name?**

Put the exact hostname of the Model Context Protocol (MCP) server under `mcp.allowed_hostnames` in the settings file:

```yaml
mcp:
  allowed_hostnames:
    - mcp.example.com
```

When the file has an `mcp` section already, add the hostname to that section instead of starting a second one. After editing, apply the change.

One entry covers one name. Listing `mcp.example.com` doesn't allow its subdomains, so a server at `eu.mcp.example.com` needs its own line:

```yaml
mcp:
  allowed_hostnames:
    - mcp.example.com
    - eu.mcp.example.com
```